**Enforcement state table for Inference hooks**

The enforcement state of Claude Enterprise Inference hooks follows from two settings:

| **Enforce verdicts** | **Mode** | State | Effect |
| --- | --- | --- | --- |
| Off | Any | Off | The AI security server is never contacted and nothing is inspected |
| On | **Shadow mode** | Shadow | The server returns verdicts, and a deny blocks nothing |
| On | **Allow the request** or **Block the request** | Enforcing | A deny blocks the request |

The AI security server is the organization's chosen service for allow or deny verdicts.